Bash sandboxing in Claude Code covers the shell commands Claude runs with the Bash, PowerShell, and Monitor tools, plus the programs those commands start. It doesn't cover Claude's file and web tools, such as Read, Edit, Write, WebFetch, and WebSearch, which run outside the sandbox and follow your permission rules. Apps that Claude controls through computer use are unsandboxed as well, as are the git commands Claude Code runs for features such as worktrees.